**Params and `headers` on a thread resume**

The params and `headers` of a stopped call carry over, credentials included, when a message thread resumes that reply. This applies to the beta threads of the Anthropic TypeScript SDK, with `resumption` enabled and the `resumption-2026-10-08` beta. You override them by passing new ones, by calling `thread.update()`, or through a tool runner's `setMessagesParams()`, though the API rejects a resume that changes most params. New `headers` replace all of the call's headers. The call's `fallback_credit_token` does not carry over, and neither do its other request options, such as `signal`.